An audit of landing-page message match and of conversion tracking is among the tasks claimed by an ad plugin in the Claude marketplace. Its listing adds that it plans A/B tests for ad creative and that it drafts copy for retargeting. All of these functions are attributed to the plugin called Ads Creation & Copy - Automations.app.